The plugins resource of the Plugins API, available to Claude Enterprise organizations, has five endpoints on two paths. At `/v1/organizations/plugins`, `GET` lists the organization's plugins and `POST` uploads a new one. At `/v1/organizations/plugins/{plugin_id}`, `GET` looks up a single plugin, `POST` chooses the version that members are served (a roll back or a promotion), and `DELETE` deletes the plugin.

```
GET    /v1/organizations/plugins
POST   /v1/organizations/plugins
GET    /v1/organizations/plugins/{plugin_id}
POST   /v1/organizations/plugins/{plugin_id}
DELETE /v1/organizations/plugins/{plugin_id}
```